**Q: Big picture, please. In what order do things happen when a web page joins a meeting with the Zoom Meeting SDK?**

A: The Zoom plugin's zoom-meeting-sdk-web skill, in Anthropic's knowledge-work-plugins repository, describes the core workflow of the Zoom Meeting SDK for Web as three steps:

1. Get a signature, which is a JWT, from your backend.
2. Call `init()` to set up the SDK.
3. Call `join()` to enter the meeting.

Both `init()` and `join()` report their outcome, either through success and error callbacks or by resolving a Promise. Which style applies depends on the integration. Client View, the full-page option built on `ZoomMtg`, uses callbacks, so `ZoomMtg.join()` is called inside the `success` callback of `ZoomMtg.init()`. Component View, the embeddable option, uses Promises, so you `await client.init()` and then `await client.join()`.